Text that came to 1,000 tokens on Claude Sonnet 4.6, Claude Sonnet 4.5 or Claude Sonnet 4 comes to roughly 1,300 after migration, an increase of about 30 percent, although each of those tokens is priced lower than before. Text measured on Claude Haiku 4.5 grows by about the same 30 percent, and there each token is priced higher. The destination model in both cases is Claude Sonnet 5.6.